**Lab exercise: a hello-world MCP tunnel on a development machine**

In this exercise you put the sample MCP server behind an MCP tunnel on Claude Platform (research preview, access by request) with Docker Compose. The manual install fits local development and testing, and it is also the path for anyone who left **Set up programmatic access** off. It has no `setup` service, so you do the provisioning yourself.

1. Open the tunnel's detail page in the Claude Console. Copy the **Domain**, which looks like `abcd1234.tunnel.anthropic.com`. Click the eye icon beside **Token** to fetch the token, then copy it.

```bash
export TUNNEL_DOMAIN=YOUR_TUNNEL_DOMAIN_HERE
export TUNNEL_TOKEN='eyJ...'
```

2. Generate a certificate authority (CA) and a server certificate with `openssl`. On the same Console page, click **Add certificate** under **Certificates** and supply `data/ca.crt`, either through **Choose file** (`.pem`, `.crt` or `.cer`) or as pasted text. Check that the **Needs certificate** badge beside the tunnel's name has disappeared.

3. In `config/mcp-proxy.yaml`, give the proxy a route. Each entry of `routes` pairs a subdomain with an upstream URL in a flat map; do not write it as a list.

```yaml
routes:
  echo: http://hello-mcp:9000
```

4. Write `docker-compose.yaml` with the `cloudflared` and `mcp-proxy` services, then append the service that the route names. The file `hello_server.py` is the sample Python server, which listens on port 9000.

```yaml
  hello-mcp:
    image: python:3.13-slim
    working_dir: /app
    volumes:
      - ./hello_server.py:/app/hello_server.py:ro
    command: sh -c "pip install --quiet mcp && python hello_server.py"
    restart: unless-stopped
```

5. Run `docker compose up -d`. The sample server's routed URL is `https://echo.<your-tunnel-domain>/mcp`. When you move on to real servers, swap the `echo` entry for your own routes or add them next to it.